The `modernize-brief` command of the code-modernization plugin writes every phase of the Modernization Brief in one exact shape, because the build commands and the progress pane read it:

```
#### Phase N — <name>
Command: /code-modernization:modernize-transform | -uplift | -reimagine      (exactly one)
Modules: <module ids exactly as in topology.json, comma separated>
Scale: S | M | L | XL
Risk: <level>; <top 2 risks and mitigations>
Entry criteria:
- [ ] <a condition that can be checked>
Exit criteria:
- [ ] <a condition that can be checked>
```

Scale is a T-shirt size anchored to the phase's share of the assessment's complexity index. It ranks phases against each other and is not a duration. The brief states no person-months, weeks, dates or delivery estimate, on the grounds that agentic work does not follow human-team productivity.